**I'm fairly new to all this and was browsing Anthropic's webinars. I assumed the best practices part of the Claude Code financial services one would only be about trading data. Am I missing something?**

Yes, the scope is wider than trading data. In Anthropic's on-demand webinar "Claude Code in Financial Services: From Analyzing Data to Modernizing Legacy Systems," the financial services best practices cover workflows in three areas: trading data analysis, risk modeling, and regulatory compliance. Anthropic calls these workflows proven. Best practices are one of three things that the webinar says viewers will learn, and the other two are legacy code modernization and live demonstrations of Claude Code.